# Exercise: Seventeen Minus Ten

Threshold compaction, the beta feature in which the API automatically summarizes older context at a token trigger, is offered through the Messages API on both hosting variants of Microsoft Foundry, with different model coverage. This Python exercise computes the gap using model display names.

```python
anthropic_hosted = {
    "Claude Fable 5.2", "Claude Fable 5.1", "Claude Fable 5",
    "Claude Mythos 5.2", "Claude Mythos 5.1", "Claude Mythos 5",
    "Claude Opus 5.6", "Claude Opus 5.5", "Claude Opus 5",
    "Claude Opus 4.8", "Claude Opus 4.7", "Claude Opus 4.6",
    "Claude Sonnet 5.6", "Claude Sonnet 5.5", "Claude Sonnet 5",
    "Claude Sonnet 4.6", "Claude Haiku 5.5",
}
azure_hosted = {
    "Claude Opus 5.5", "Claude Opus 5", "Claude Opus 4.8",
    "Claude Sonnet 5.6", "Claude Sonnet 5.5", "Claude Sonnet 5",
    "Claude Haiku 5.5",
}
missing = anthropic_hosted - azure_hosted
print(len(anthropic_hosted), len(azure_hosted), len(missing))  # 17 7 10
```

**Question 1. Which other platform matches the first set?** Claude Models on Google Cloud (Google managed) offers the feature for exactly the same 17 models as Microsoft Foundry (hosted on Anthropic), drawn from the Fable, Mythos, Opus, Sonnet and Haiku families.

**Question 2. How do the seven Azure-hosted models divide?** Microsoft Foundry (hosted on Azure) lists three Opus models, three Sonnet models and one Haiku model.

**Question 3. What is in `missing`?** Six of the ten entries come from two families that Azure hosting omits completely: the 5.2, 5.1 and 5 versions of Claude Fable and of Claude Mythos. The other four are single versions within families that Azure hosting otherwise covers: Claude Opus 5.6, Claude Opus 4.7, Claude Opus 4.6 and Claude Sonnet 4.6.

**Question 4. Does any model appear only on Azure hosting?** No. Every one of the seven is also in the Anthropic-hosted set.